**Adding a `known_hosts` line when `ssh` refuses an unknown key**

A `known_hosts` line from the machine's manager is the fix when terminal `ssh` refuses an unknown host key without asking, during a check of a key that Claude Desktop refused. Get the line from whoever manages that machine, and don't fetch it over the connection that you're checking. Add it to your own `known_hosts` file, using the name from `ssh`'s message as the line's hostname. Then run `ssh` again, and retry in Desktop once `ssh` accepts the key.